**I'm going through AI Producer by OpusClip before adding it to Claude, and I'm curious about the housekeeping side. Apart from the editing itself, what tools does it have for keeping track of my work?**

The Claude marketplace listing for AI Producer by OpusClip, a video-editing connector, shows eleven tools for projects, the workspace and tasks. The project group has `list_projects`, `get_project`, `list_project_assets`, `get_project_asset`, `list_versions` and `finish_project`. For the workspace there are `list_workspace`, `get_workspace_file` and `commit_workspace`. Tasks are covered by `get_task` and `cancel_task`.

Four more tools appear on the same list outside those groups: `get_view_url`, `get_export_url`, `get_pricing` and `get_chat_history`.